**After the email-agent demo forwards a bug report, how can I tell in my inbox which reports already went to engineering?**

Look for the label `FORWARDED_TO_ENG`. In the email-agent demo from anthropics/claude-agent-sdk-demos, the TypeScript handler of the `forward_bugs_to_engineering` action template (a one-click operation run from the chat) applies that label to the customer's original email, identified by the `emailId` parameter:

```typescript
await context.addLabel(emailId, "FORWARDED_TO_ENG");
```

The order matters when you rely on the label. This call runs after the awaited `context.sendEmail` call that sends the forward, inside the same try block, so if sending throws an error, the original email is not labeled.